The Cost page of the Claude Console was opened to users with the Developer role on June 23, 2025. Until that date, the Developer role allowed access to the Console's Usage page but not to the Cost page. The Usage page had itself been extended a month earlier: on May 22, 2025, Anthropic added minute-level and hour-level granularity to it, together with the rates of 429 errors.